**Q: Our Claude API system prompt is huge. If I cut it in half, will my bill drop a lot?**

Probably less than you expect, if the prompt is cached. In a Claude-powered app, prompt cost follows the extra actions the prompt triggers, not its length. In one measured cost decomposition, a single extra tool round (one more cycle of calling a tool and processing the result) added roughly a third of the per-case cost. Longer text that triggered nothing was nearly free, on the condition that prompt caching covered it.

So confirm caching first: `cache_read_input_tokens` should be nonzero in responses. Then look for instructions that cause additional tool rounds. The one-third figure describes a single benchmark measurement, so re-measure it on your own eval with your own model.